**Q: A colleague made a PNG with Claude, then sent me a screenshot of it. I tried the Claude Content Checker and it found nothing. What happened?**

The screenshot likely explains it. When Claude generates a supported file type such as a PNG or JPEG, it attaches a Content Credential, which is signed provenance metadata following the C2PA (Coalition for Content Provenance and Authenticity) open standard. Because the credential is metadata attached to the file, it can be stripped by screenshots, format conversion, re-saving, or other means, and the file may then carry no detectable mark. Ask your colleague for the original file and run that through the free Claude Content Checker. An empty result on the screenshot doesn't mean Claude wasn't involved.